A contractor delivered a search tool to Nnamdi's engineering firm as a single packaged file, `internal-search.mcpb`. Nnamdi wants it included in the add-on folder that he already copies to every device running Claude Desktop on 3P.

The file is a desktop extension, a local MCP server bundled as a `.mcpb` or `.dxt` file. In Claude Desktop 20.10192.0 or later, a plugin in the organization plugins directory (`org-plugins/`) can include one. Nnamdi puts the file in the plugin's folder and gives its path from that folder in `plugin.json`:

```json
"mcpServers": "./internal-search.mcpb"
```

Claude Desktop doesn't start a file that requires a setting from the user, such as an API key, or a file that `plugin.json` names by its web address. Versions earlier than 20.10192.0 don't start any such file from this directory.